**`fallbacks` availability by API and platform**

`fallbacks` asks the Claude API to re-run a policy-declined Claude Fable 5.2 request on another model, but the beta parameter is not usable everywhere.

- Batches API: rejects the parameter.
- Amazon Bedrock: unavailable.
- Vertex AI: unavailable.
- Microsoft Foundry: unavailable.
- Claude Platform on AWS: Anthropic does not list it as supported there.

The advice to include `fallbacks` by default for `claude-fable-5-2` applies to Messages API calls such as those sent to `https://api.anthropic.com/v1/messages`.